An observatory's night-log summarizer is written in a niche language with only a bare HTTP library. Its developer holds a signed token from the identity provider and needs to know what to post to get Claude API access.

Workload Identity Federation (WIF) handles this at `POST /v1/oauth/token`, which takes a JSON body:

```json
{
  "grant_type": "urn:ietf:params:oauth:grant-type:jwt-bearer",
  "assertion": "<OIDC JWT>",
  "federation_rule_id": "fdrl_...",
  "organization_id": "<UUID>",
  "workspace_id": "wrkspc_..."
}
```

Four fields belong in every request: the fixed `grant_type` string, the OIDC JWT in `assertion`, the tagged ID of the federation rule to evaluate, and the UUID of the Anthropic organization. The fifth, `workspace_id`, names the workspace that the minted token is scoped to. It becomes mandatory only when the rule is enabled for all workspaces or for more than one, so the observatory can drop that line if its rule has a single workspace.